Block-level `cache_control` markers, called explicit cache breakpoints, let the developer decide where a cached prefix ends in a Claude Messages API request. They are the better choice over automatic caching (one top-level `cache_control` field, with the breakpoint placed by the system) in two situations. The first is a prompt whose sections change at different frequencies, so that each section benefits from being cached separately. The second is any case that calls for fine-grained control over exactly which content goes into the cache.